**Why a correct Agent Skill output can fail its eval**

Suppose a skill reports revenue correctly in its own words, and the eval check reads "The output uses exactly the phrase 'Total Revenue: $X'". The run fails even though the answer is right, because the check is too brittle. The opposite problem appears with "The output is good", which is too vague for anyone to grade. Agent Skill evals call their pass/fail statements assertions, and both of these are weak assertions.